If an application needs a million tokens of context and replies of up to 128K tokens from synchronous Messages API calls, those two requirements will not narrow the choice among five Claude models. The legacy Claude Fable 5 meets them, and so do Claude Fable 5.2, Claude Opus 5.6, Claude Sonnet 5.6 and Claude Haiku 5.5. The first figure is the context window (1M tokens), and the second is max output, stated as the synchronous Messages API limit.